An engineer working on a freight-tracking dashboard is assembling a Claude API request by hand in a desktop HTTP client. He signed in through the `ant` command-line tool with `ant auth login` and printed his access token, but he is unsure which header field should hold it.

The access token travels in the `Authorization` header as a bearer token, which means that the header value is the word `Bearer`, a space and then the token:

```text
Authorization: Bearer <token>
anthropic-version: 2026-10-21
content-type: application/json
```

He fills in `<token>` with the output of `ant auth print-credentials --access-token`, which prints the token for the active CLI profile. The other two lines are the headers that accompany the token in a `curl` call to `https://api.anthropic.com/v1/messages`. He leaves the token out of `x-api-key`, since that header takes only API keys.